**What prompt caching costs on the Claude API**

Prompt caching lets the Claude API resume from a stored prompt prefix instead of processing it again. Both styles of caching are supported on all active Claude models: automatic caching, enabled by one top-level `cache_control` field, and explicit breakpoints, placed on individual content blocks. The two share the same infrastructure, so pricing, minimum token thresholds, context ordering requirements and the 20-block lookback window are identical whichever you choose.

Cache prices are multiples of a model's base input token price. The write price depends on the entry's time to live (TTL). Tokens written with a 5-minute TTL cost 1.25 times the base input price, and tokens written with a 1-hour TTL cost 2 times that price.

Reads depend on the model, so no single figure describes them all:

| Models | Cache read multiplier |
| --- | --- |
| Claude Fable 5.2, Mythos 5.2, Fable 5.1, Mythos 5.1 | 0.025x |
| Claude Opus 5.6, Opus 5.5, Sonnet 5.6, Sonnet 5.5 | 0.05x |
| All other models | 0.1x (standard) |

Claude Opus 5.6 shows the arithmetic. Its base input price is $4 per million tokens, so a 5-minute write is $5, a 1-hour write is $8, and a read is $0.20.

These multipliers do not replace other pricing modifiers. They stack with the Batch API discount, long context pricing and data residency. Where a model is priced by prompt length, tokens read from or written to the cache still count toward the length of the request's prompt.